Volunteers at a community tool-lending shed snap a picture of each donated drill or sander, then type a description into the catalog app by hand. The app's developer wants the picture itself to produce a draft entry.

Vision is the Claude Platform feature for this: Claude can read and analyze images that are sent to it. All current models accept image input as well as text, namely Claude Fable 5.2, Claude Opus 5.6, Claude Sonnet 5.6 and Claude Haiku 5.5. Their output is text, which suits a catalog description. The app sends the photo with a request for a draft and shows the reply to the volunteer.

Vision is one of many platform features. Others include streaming, computer use, fast mode, prompt caching, thinking, web search and file handling, and the features overview carries the full list.